**Q: A colleague told me the TikTok for Business MCP Server is only a reporting connector for Claude. True?**

No, reporting is one of four functions. The TikTok for Business MCP Server, which is built on the Model Context Protocol (MCP), exposes four core advertising functions as tools: campaign management, performance reporting, audience configuration and creative operations. Its listing in the Claude marketplace calls them "a set of reliable, production-ready tools," which is the listing's own description. The listing also says the server allows AI agents to manage, optimize and report on TikTok advertising through simple, structured instructions, so managing and optimizing are part of its stated scope alongside reporting.